**Computer use on macOS in Claude Code 2.1.345**

Computer use on macOS changed in Claude Code 2.1.345, released on December 10, 2026, in how it treated apps that the user had already allowed. When the user typed a new prompt, Claude could again use any app allowed in the last 24 hours. The release described this change for macOS only.